**`claude logs <id|name>`**

The Claude Code CLI command `claude logs <id|name>` prints recent output from a background session, one of the parallel sessions that agent view (`claude agents`) monitors and dispatches. The argument identifies which session to read, for example by its ID:

```
claude logs 7c5dcf5d
```

Part of the session's name is accepted in place of the ID, but only on Claude Code v2.1.290 or later.